Idiolect, a Claude marketplace plugin for writing in a user's own voice, begins with a single capture step. The user provides a few things they have actually written, and Idiolect turns them into a portable profile describing how that person writes. According to the listing, the voice is captured once.